**"Your own server certificate" for an MCP tunnel: responsibilities**

"Your own server certificate" is the Claude Enterprise MCP tunnel option in which you issue the proxy's certificate from your own certificate authority (CA). The deployment then has neither a setup component nor a renewal job, so renewing the certificate before it expires is your task. Dedicate the CA to the tunnel. A person who holds a connect token and can get a certificate for your tunnel domain from that CA can impersonate your proxy.